"Claude in Microsoft Foundry: Building agents for production" is an on-demand webinar on claude.com that walks through three tasks. The first is deploying Claude models in Microsoft Foundry. The second is connecting those models to real business workflows. The third is applying the governance and observability controls that production systems require. The walkthrough is meant for developers and architects moving a Claude-powered agent into production on Azure.